**Opening everything just in case**

A bike-share maintenance planner calls one station-status service, but its developer is tempted to give the agent the whole internet to avoid future edits. Claude Managed Agents cloud environments (beta, header `managed-agents-2026-04-01`) configure the agent's sandbox and offer two networking modes.

`limited` is the one to use unless the agent must reach sites that cannot be listed in advance. `unrestricted` gives full outbound access except for a general safety blocklist, and it carries risks to review before choosing it. The planner's single destination is known, so `limited` fits, with an explicit `allowed_hosts` list. In Python, using a placeholder host:

```python
environment = client.beta.environments.create(
    name="station-planner",
    config={
        "type": "cloud",
        "networking": {"type": "limited", "allowed_hosts": ["api.example.com"]},
    },
)
```

The developer should grant only the minimum access the agent requires and audit the allowed hosts regularly.